Permission policies in Claude Managed Agents can put an approval step in front of the web tools. With such a policy, an agent needs approval before it runs a search with `web_search` or reads a page with `web_fetch`. On a self-hosted server where web tools are turned on, permission policies are the feature for requiring that sign-off.